# The `anthropic-user-profile-id` header in Claude API linked billing

Linked billing, a beta feature of Claude Platform OAuth, lets an app charge a Claude API request to a customer's Claude organization. A connection ties that organization to one of the app's *user profiles*. To bill the customer, a request can set `bill_to: "user_profile"` in `billing_policy` and name the profile in a header:

```
anthropic-user-profile-id: <the customer's user profile ID>
```

Alternatively, the request can use the customer's access token, in which case the header isn't needed.

Three mistakes involving the profile each return a 400.

**The header is absent.** A request that sets `bill_to: "user_profile"` without the header gets `user_profile_required`. Adding the customer's user profile ID resolves it.

**The header holds a bad value.** An ID that is malformed, or that isn't one of your organization's user profiles, yields `invalid_request_error` with no error code. Replace the value with the customer's user profile ID.

**The profile disagrees with the token.** A request that uses one customer's access token and names another user profile also gets `invalid_request_error` with no code. Only that customer's profile may be named.

The `billing_policy` parameter has rules of its own, each enforced with the same uncoded `400 invalid_request_error`. Sending it requires the `user-profiles-billing-2026-10-01` beta header, and only requests that send `billing_policy` need that header. A missing or invalid field inside `billing_policy` must be corrected. Combining a customer's access token with `bill_to: "self"` is refused as well, because requests that you pay for go out as your operator service account, the service account that operates your OAuth app.

Endpoints, parameters and behavior can change during the beta.